**Q: On Windows, Claude Code splits long Bash commands into multiple arguments. Can I stop that from my user settings?**

The behavior can be stopped, but not from your user settings. The key is `disableWindowsBashCommandSplit`, which stops Claude Code on Windows from splitting a long Bash command into multiple arguments. Its scope is `Managed`, so it can only go in the managed settings your organization deploys, and `~/.claude/settings.json`, `.claude/settings.json` and `.claude/settings.local.json` aren't valid homes for it. If you need the splitting turned off, ask whoever deploys your organization's managed settings to add `disableWindowsBashCommandSplit` there.